Before announcing a new restriction to staff, Mei, an IT administrator, wants proof that Claude really stays out of tagged files and mail.

She can test sensitivity label blocking, the beta feature for Claude Enterprise plans that blocks chosen Microsoft Purview labels, through the Microsoft 365 connector. She prepares two items:

- a OneDrive or SharePoint file with a blocked label that doesn't apply encryption
- an email with a blocked label, sent from another account

She allows a few minutes after labeling them, and 30 minutes after any change to the blocklist. Then she asks Claude to open the file and the email with the connector. Claude should respond with a message that it can't show their content, or say that it can't find them. This test covers the connector only, so the Excel, PowerPoint, Word, and Outlook add-ins need their own check.